A grant-writing tool offers a button that rewrites a nonprofit's entire proposal in a clearer voice. Its developer chose the `max` effort level on Claude Fable 5.1, hoping for the best prose. Users now wait a long time before any text appears, and output token counts run well beyond the proposal's length.

Both symptoms have one explanation. At `xhigh` effort, and more so at `max`, Claude Fable 5.1 can spend longer thinking, the reasoning it does before the reply starts. When one request asks for a long deliverable, such as a complete rewrite of a long document, the model might draft much of it during thinking and then write it out a second time as the reply. The result is a longer wait and more output tokens.

Running such requests at `high`, the recommended starting point, is the simplest approach. Choose `xhigh` or `max` only after measuring a quality gain.